A developer who learns three steps can build any feature of the Zoom Video SDK, according to the partner-built Zoom plugin for Claude. The steps are to obtain a singleton object (SDK, helpers, session, users), to implement event callbacks through `IZoomVideoSDKDelegate`, and then to subscribe, call methods and receive events. The plugin calls this the universal 3-step pattern and says every feature works the same way. It is set out in the Windows concept guide titled "SDK Architecture Pattern", found in the anthropics/knowledge-work-plugins repository on GitHub.